**Q: One of our agent proxy rules has vanished. Which event should I search for, and what will it tell me?**

Search for `ccr_agent_proxy_rule_deleted` in the Claude Compliance API, which records that an agent proxy rule (a rule that decides what happens to a session's matching outbound requests) was deleted:

```
GET /v1/compliance/activities?activity_types[]=ccr_agent_proxy_rule_deleted
```

Each activity carries `rule_id`, the deleted rule (for example `"apr_01HX..."`), and `profile_id`, the agent proxy profile it belonged to (for example `"capp_01HX..."`). Two more fields help explain the cause: the boolean `deleted_with_profile` and the optional `cascade_trigger_credential_id`. The activity also has an `actor`. Match on `rule_id` to find your rule, and keep paging until `has_more` is `false`, because a page can hold fewer than `limit` activities.